Lucía, a computer science student building a class project, has registered her server's address and received a challenge containing a short token. She echoed the token back unchanged and is unsure what the reply should really contain.

The webhook server example in the Zoom plugin, in Anthropic's knowledge-work-plugins repository, shows how to pass Zoom's CRC (Challenge-Response Check) validation. The server hashes the received `plainToken` with HMAC-SHA256, using the webhook secret token as the key, and takes a hex digest. It then responds with status 200 and JSON holding two fields, the original `plainToken` and the hash as `encryptedToken`:

```javascript
function handleCRC(req, res) {
  const { plainToken } = req.body.payload;

  const encryptedToken = crypto
    .createHmac('sha256', WEBHOOK_SECRET_TOKEN)
    .update(plainToken)
    .digest('hex');

  res.status(200).json({
    plainToken,
    encryptedToken
  });
}
```

`WEBHOOK_SECRET_TOKEN` holds the app's secret token. Lucía's reply lacked `encryptedToken`, and the full reply has to go out within 3 seconds.